**Q: Beyond filtering alerts and suggesting fixes, what else does Semgrep use LLMs for?**

Anthropic's case study lists three further Semgrep features powered by large language models, including Claude:

- **Breaking change analysis** examines dependency upgrades for breaking changes and automatically creates upgrade PRs (pull requests) that tell developers whether the version bump is safe or whether they need to refactor.
- **File sensitivity classification** assesses how critical files are, elevating issues in high-risk components like auth or payments over those in low-risk ones.
- **Rule-writing** turns instructions in natural language into deterministic Semgrep rules.

Semgrep's stated purpose for its LLM-powered features as a group is to help security teams cut noise, automate routine tasks and generate fixes.